**One-time project preparation for Claude on Google Cloud**

Project preparation for Claude Models on Google Cloud (Google managed) consists of two steps: turning on the Agent Platform API and enabling a Claude model. Nobody can call Claude from the Google Cloud project until both are done. They are carried out once per project, usually by an admin. If someone has already completed them for your project, skip ahead to giving your own account access.